A hobbyist programmer assumes that anything stored in her browser by an outside company must be optional tracking. Looking at claude.ai, she spots names that point to Stripe and Cloudflare and searches for a switch to decline them.

That switch does not exist for these entries. On Anthropic's websites, some necessary cookies, the ones that provide basic functionality and cannot be refused, come from third parties: Stripe, Cloudflare, Google, Intercom and YouTube. They include:

- Stripe's `__stripe_mid`, for security: 1 year, on anthropic.com and claude.ai
- Cloudflare's `__cf_bm`, for security: 30 minutes, on anthropic.com, claude.ai and console.anthropic.com
- Cloudflare's `cf_clearance`, for security: 1 year, on the same three domains
- Various Google security cookies, for functionality and security: various lifespans, on google.com

The category, rather than the company, decides whether a cookie is necessary. Google also appears under Anthropic's analytics and marketing cookies, which are not necessary.